**Six ways to change permissions in the TypeScript Agent SDK**

Permission changes fall into three groups. Rules can be added, replaced or removed (`addRules`, `replaceRules`, `removeRules`), the mode can be set (`setMode`), and directories can be added or removed (`addDirectories`, `removeDirectories`). Whichever operation you describe, its name goes in `type`, and a `destination` of type `PermissionUpdateDestination`, such as `"session"`, is always required.

```typescript
{
  type: "addDirectories",
  directories: ["/data"],
  destination: "localSettings"
}
```

The TypeScript Agent SDK collects these six object shapes in a single union called `PermissionUpdate`.